A security architect is writing an internal briefing and needs one honest sentence on what the new restriction in the Claude add-ins protects against. His draft says it "prevents staff from sharing tagged content with Claude."

That wording overstates it. Sensitivity label blocking, an Enterprise plan setting for Claude for Excel, PowerPoint, Word, and Outlook, helps prevent accidental use of content with blocked Microsoft Purview labels. An employee who opens the pane on a blocked document by mistake sees "Claude is unavailable for this document," and Claude does not read it. The feature does not stop someone who deliberately works around it. Pasted or typed text is not covered, for example, and images have no label check of their own. His briefing should describe it as a guard against mistakes that sits alongside the organization's own access controls.